A data platform lead at a retailer has finished answering Claude's questions about the company warehouse. He asks what shapes the files Claude will now write and in what form he will receive them.

In the last two Bootstrap phases, the data-context-extractor skill in Anthropic's Data Analyst plugin points Claude to three of its own files. `references/skill-template.md` is the template for the new skill's SKILL.md. `references/sql-dialects.md` supplies SQL dialect notes, and Claude includes the ones appropriate to the warehouse in use. `references/domain-template.md` is the template for reference files. Delivery then has three steps: create all files in the skill directory, package them as a zip file, and present the result to the user with a summary of what was captured. The lead ends up with one zip and a summary he can check against his answers.